**The move check in standalone Claude Design flagged a pile of files in my design system. What do I do for each message?**

Each message from the check, which tests whether a design system can move to Claude, has its own fix:

| What the check says | Fix for those files |
|---|---|
| Too large for an artifact | Shrink or remove them |
| With a name an artifact can't use | Rename them |
| A kind an artifact can't hold | Convert or remove them |
| Can't go in a design system artifact | Remove them |
| Can't be opened | Save them again, or remove them |
| With characters that can't be read | Fix or remove them |
| Contents missing | Remove them |

Afterward, click "Check again" until you see "Nothing found in the way."